**Domain allowlist row under Allow network egress**

**Domain allowlist** appears under the **Allow network egress** toggle at **Organization settings > Capabilities**. With the unified HIPAA configuration applied, an Owner sets it for Claude Code cloud sessions in personal environments. **Package managers only** allows the npm, Yarn, PyPI, and crates.io registries and a few other hosts, such as Ubuntu's package archives and `raw.githubusercontent.com`, but sessions don't get the whole default allowlist. **None** allows only the hosts listed under **Additional allowed domains**.